**Q: What's a "replay" in the `ai-readiness` skill?**

A replay is one successful play run at multiple companies, and the `ai-readiness` skill in Anthropic's anthropics/financial-services repository calls it the highest-leverage move in a portfolio. Each replay is listed with a lead company that proves it and follower companies that copy it. The skill scans for three kinds:

- **Same sector, same function:** two healthcare services companies with manual prior-auth can share one implementation across two deployments.
- **Same tool, different company:** a working invoice-processing setup at one company makes other companies above a set AP (accounts payable) volume fast followers.
- **Shared vendor leverage:** three portfolio companies buying the same tool is a pricing conversation.